Every agent that reports on a private channel has a blind spot there, while open context means new people start with history rather than an empty inbox. For these reasons Anthropic's article on human-agent teams at Slack advises opening up non-sensitive projects, announcements and Q&A channels, and Jaime DeLanghe suggests going private only with a specific reason to gate context and knowledge. The practice is public-by-default channels, which Slack has recommended since its earliest days.